**Why the demo should not be scaled out**

An operations engineer is asked to host the travel demo from Anthropic's anthropics/commerce-agents repository for an internal workshop. His habit is to start several server workers so that a crowd can connect at once, and he checks whether that applies here.

It does not. The commerce-agents examples run one worker, because sessions, carts and staged changes live in one process's memory in `demo_common`, the host code that the four example APIs share. A staged change is a merchant write that is held until a person approves it.

Since that state belongs to a single process, a second worker would not hold the cart a shopper filled or the change a merchant staged in the first. He keeps the workshop server at one worker, as the examples are designed to run.